A broken guard script does not automatically stop a skill's load-time shell command in Claude Code. Should a `command`, `http`, or `mcp_tool` hook time out or fail, say with exit code 1 and no JSON output, the injected command goes ahead. It is stopped in two situations: when the hook is one whose failure blocks the action, which setting `onFailure` to `"block"` achieves, and when a timeout occurs in a Code Mode session in which Claude has already run code. This is how failures are handled on `PreSkillShellCommand`, available from v2.1.332.